Rafael, an IT administrator at a travel company, is asked to approve a Claude add-on that the marketing team wants for its policy documents and cookie banner. His first check is always the same: what can it make, and what can it remove?

The add-on is the iubenda plugin for Claude, and its tool list shows five create tools, each paired with a delete tool that has the same ending:

```
create_site                    delete_site
create_privacy_cookie_policy   delete_privacy_cookie_policy
create_terms_conditions        delete_terms_conditions
create_cookie_solution         delete_cookie_solution
create_site_pcp_service        delete_site_pcp_service
```

Every create tool has a matching delete tool, which gives ten names for Rafael's approval record. He also notes that, according to iubenda's listing, Claude asks before anything final or permanent, such as deleting a site.